Months after someone blocked a host with default settings, a teammate tries to give Claude a password for that same service and the call fails. A Claude Tag block entry matches every port by default, 443 included, and a port 443 block in any one of your Bundles prevents new credentials for that host. The beta Claude Tag API for Claude Enterprise organizations reports this as `credential_host_restricted`. List each Bundle's domain entries to find the block. Credentials already in place follow the order of precedence instead.